Marisol keeps the books for a small landscaping firm. On Monday she wrote to Anthropic about a charge, closed the chat window, and has been refreshing her work inbox ever since. Nothing has arrived there. She had been signed in to her Claude Pro account, which she registered with her personal address.

Her personal inbox is the place to look. Anthropic's support team sends replies to the email address on the Claude account that a user was signed in with when the support conversation began. Every reply also shows up in the support messenger, the chat panel she first used. To reopen it, she can log in to Claude, click her initials or name in the lower left corner, select "Help," and then select "Get help." Answering the email from her personal inbox continues that same conversation.